**Q: When a lesson gets differentiated, I assumed the below-level version would be an easier task with the hardest cases dropped. Is that how the k12-teacher-skills rubrics see it?**

It isn't. The "grade-level access for all students" check, part of the Rigor bucket in Anthropic's k12-teacher-skills rubrics, requires that no materials simplify below the standard's cognitive demand without a scaffold that preserves the core challenge. Access supports are additive, not reductive. The check applies across tiers in differentiated materials. Below-level materials therefore include the full standard, including its hardest cases, and they come with scaffolding rather than a simplified version of the task.